The Azure Identity library is installed alongside the Anthropic SDK, in several languages, when Claude in Microsoft Foundry is called with Microsoft Entra ID authentication. Java adds `com.azure:azure-identity` at the latest version on Maven Central. Python, TypeScript, Go and Rust use these commands, and the Rust one also adds `anyhow`:

```bash
# Python
pip install azure-identity

# TypeScript
npm install @azure/identity

# Go
go get github.com/Azure/azure-sdk-for-go/sdk/azidentity

# Rust
cargo add anyhow azure_core azure_identity
```